**How do I add an operator instruction halfway through a chat?**

*Ten turns in, I need Claude to follow a new rule. I've been rewriting the top-level `system` field, which kills my prompt cache. Is there another way in the Messages API?*

On supported models, use a mid-conversation system message. Append an entry with `role` set to `"system"` to the `messages` array at the point where the instruction should begin to apply, for example directly after the latest user turn:

```json
{"role": "system", "content": [{"type": "text", "text": "From now on, answer in French."}]}
```

The text is applied as a system instruction, not as ordinary user text. With caching enabled through `cache_control` and the new message placed after the breakpoint, the cached prefix stays unchanged and the next request still reads it from cache.